A Go team whose Amazon Bedrock setup relies on `InvokeModel` should not reach for `bedrock.NewMantleClient`, because that function belongs to the `bedrock-mantle` endpoint. The `InvokeModel` API goes with `bedrock-runtime`. For that endpoint, the `github.com/anthropics/anthropic-sdk-go/v2/bedrock` package in the Anthropic Go SDK gives a choice between passing a context to `bedrock.WithLoadDefaultConfig(ctx)` and passing a config to `bedrock.WithConfig(cfg)`.